**Long conversation, lots of thinking. What happens if my input plus `max_tokens` won't fit in the context window?**

The Claude API accepts the request even though the sum is larger than the window. Generation goes ahead, and if it reaches the limit, it ends with a `stop_reason` of `model_context_window_exceeded`. Check for that value to recognize a response that stopped because the window filled up.

Thinking contributes to this total: new reasoning uses the window, and so do earlier thinking blocks on models that keep them, such as Claude Opus 5.5. To find out how large a conversation is ahead of time, use token counting, which measures it before you send it.